eSentire, a managed detection and response (MDR) company, deployed agentic investigations powered by Claude on its Atlas platform. After that deployment it detected 41% more confirmed attacks per customer, while its overall alert volume fell by 11%, according to Anthropic's customer case study. The case study sums up the two figures together as more real threats caught with less noise.